A Mac running a macOS version older than 13.3 does not meet the desktop requirements of Claude for Word, so its user should open Word on the web in a current browser instead. With macOS 13.3 or later, the minimum is Word on Mac version 16.61, build 22040100. On Windows, the floor is Version 2205, build 15202.10000, together with a Microsoft 365 subscription. Those two desktop setups and Word on the web are the supported environments for the Claude for Word add-in.